**Testing a grader against the owner's judgment**

Before an eval's scores can guide a deploy decision for a Claude-powered app, the person who owns the app has to agree with how those scores are assigned. The build-eval workflow settles this with a small sample. About five cases are graded, the owner opens them one by one in `report.html` instead of reading a chat recap, and each grade is held against the owner's own opinion. That sample of graded cases is the grading pilot.